**Using technology for risk measurement isn't new for investment firms, right? This has been going on for a while?**

Right. In its August 2026 article on Millennium's digital risk analyst, Anthropic says investment firms have spent decades using technology to improve how they measure risk. It describes that history as a move from traditional assessments toward more complex real-time scenario analysis. Anthropic offers this as the background for the digital risk analyst it is co-developing with Millennium, which draws on Millennium's proprietary data and Claude.